**`str_replace`: precise edits with the Claude text editor tool**

`str_replace` is the command of the text editor tool (`str_replace_based_edit_tool`, Claude Messages API) that replaces a specific string in a file with a new string. It serves precise edits. Four parameters describe the change: `command` must be `str_replace`, `path` is the file to modify, `old_str` is the text to replace, and `new_str` is the text inserted in its place.

```json
{
  "type": "tool_use",
  "id": "toolu_01A09q90qw90lq917835lq9",
  "name": "str_replace_based_edit_tool",
  "input": {
    "command": "str_replace",
    "path": "primes.py",
    "old_str": "for num in range(2, limit + 1)",
    "new_str": "for num in range(2, limit + 1):"
  }
}
```